# Memo to the platform team: browser use at a glance

This memo collects the deployment facts for Claude's browser use tool, the toolset of type `browser_toolset_20260801` that lets Claude work with webpages in a browser our application runs.

**Where it runs.** The tool has stable status on each of these platforms:

- Claude API
- Amazon Bedrock
- Amazon Bedrock (bedrock-runtime)
- Claude Platform on AWS
- Claude Models on Google Cloud (Anthropic managed)
- Claude Models on Google Cloud (Google managed)
- Microsoft Foundry

Claude Managed Agents is the exception to remember, since the tool isn't currently available there.

**Which models accept it.**

| Family | Model IDs |
|---|---|
| Fable | `claude-fable-5-2`, `claude-fable-5-1`, `claude-fable-5` |
| Mythos | `claude-mythos-5-2`, `claude-mythos-5-1`, `claude-mythos-5` |
| Opus | `claude-opus-5-6`, `claude-opus-5-5`, `claude-opus-5`, `claude-opus-4-8` |
| Sonnet | `claude-sonnet-5-6`, `claude-sonnet-5-5`, `claude-sonnet-5` |
| Haiku | `claude-haiku-5-5` |

**Data handling.** Browser use is eligible for zero data retention (ZDR), though restrictions apply to Covered Models. The tool is client-side, so Anthropic doesn't execute the browser actions, and it keeps no page content beyond standard API handling.

**How we would build on it.** Anthropic's Python and TypeScript SDKs include a browser toolset class. That class is in beta even though the tool is stable, and our dependency records should note the two statuses separately. The suggested starting points are the SDK toolsets or a partner's integration. The remaining route is to receive Claude's tool calls and handle them in code we write ourselves.